An IT administrator at an architecture firm wants interns to see only the public template library through the company's AI tool, while senior staff also see active project drawings. He has heard that a Model Context Protocol (MCP) server's catalogue can't differ between connections, and fears he needs two servers.

One server is enough. In the MCP 2026-07-28 specification, the set of resources (URI-identified data shared as model context) returned by `resources/list` MAY vary by the authorization presented on the request. The server can return only the resources that the caller's granted scopes permit.

This is allowed because credentials are per-request input and not connection state. The server should filter on the credentials that come with each `resources/list` request. The set still MUST NOT vary per connection or as a side effect of other requests on the connection.